Blending in with the surrounding chat, in light or dark mode and from one host to another, takes three steps for an MCP-app widget. It leaves its background transparent, since the host draws its own card chrome around the iframe. It declares `<meta name="color-scheme" content="light dark" />`. And it draws colors from the host's CSS tokens, including `--color-text-primary` for its `--ink` variable, `--color-text-secondary` for `--sub` and `--color-border-default` for `--line`. These steps come from the "Theme & host styles" guidance of the `build-mcp-app` skill in Anthropic's mcp-server-dev plugin.

```css
html, body { background: transparent; color: var(--ink); }
```